**Planned maintenance windows in the availability calculation**

The OEE reference of the `daily-production-report` skill in Anthropic's Claude for Manufacturing plugin lists planned downtime counted as downtime among its denominator traps. Availability is run time divided by planned production time, and a scheduled PM (planned maintenance) window is excluded from that denominator. It is not recorded as a stoppage. The file's reason is that counting such a window as unavailability punishes a plant for doing maintenance correctly.